**Can I set `max_iterations` to 50 on an outcome for a hard task?**

*I'm sending `user.define_outcome` to a Claude Managed Agents session and want lots of headroom. Also, do I need to generate an ID for the outcome myself?*

Fifty is over the limit. In the Managed Agents beta, `max_iterations` on a `user.define_outcome` event (the event that states a goal with a description and a required rubric) has a maximum of 20. Omit the field and it defaults to 3, so set it explicitly when you want the most room:

```json
{
  "type": "user.define_outcome",
  "description": "Migrate the test suite",
  "rubric": { "type": "text", "content": "All tests pass." },
  "max_iterations": 20
}
```

You don't make up an ID. The event is echoed back with an `outcome_id` and a `processed_at` field, so read the ID from the echoed event.